Resources created before you adopted the Anthropic Terraform provider can be brought under its management without writing their blocks from scratch. Look up the import ID on the resource's reference page in the Terraform Registry, and pair it with a Terraform address. Have Terraform generate the configuration with `terraform plan -generate-config-out=generated.tf`, add the values that `generated.tf` is missing, review with `terraform plan`, and run `terraform apply` to finish. The pairing of address and ID goes in an `import` block:

```hcl
import {
  to = anthropic_workspace.research
  id = "wrkspc_01AbCdEf23GhIj"
}
```